Captured content in the OpenTelemetry export from Cowork tasks and Code sessions, a raw API body for instance, was cut at 61,440 characters by default in third-party deployments of Claude Desktop v2.31226.0 (2026-10-08). Administrators who wanted shorter or longer captures could move that cutoff as low as 256 characters or as high as 15,000,000. The setting that release introduced for the purpose is `otlpAttrMaxChars`.